**How do I block Claude mobile access for the entire org? Am I exempt as owner?**

You aren't exempt. The Mobile app restriction setting, available on Team and Enterprise plans, applies to every user in the organization, owners included. If you end up blocked, you can change the setting from a computer.

To turn it on:

1. Go to Organization settings > Capabilities > Claude mobile apps.
2. Select an option under Mobile app restriction.
3. Confirm the change if you're adding a restriction or making it stricter.

Allow up to 15 minutes for the change to take effect. Some things that are already open, such as a voice call in progress, can continue longer than that.